**Q: So what happens when a conversation is simply too big for a span? Does the export fail?**

The content gets shortened instead. With Full content mode, where Claude OpenTelemetry spans include prompts and responses, each span carries up to 0.75 MB of content by default. Past the limit, the Anthropic SDK or the Claude API trims the content and sets `anthropic.content.truncated` to `true`, so you can filter for affected spans.

Which part goes depends on the span. A request span sacrifices the system prompt and the earliest messages first. A tool span works from the other direction and drops blocks from the end of the tool result. If your observability platform accepts larger payloads, you can raise or remove the limit to keep long prompts and responses whole.